**Q: My manager doesn't find eval scores convincing. What can I add to the report on our Claude app's improvements so she can judge for herself?**

Add two or three before/after transcript pairs. Each pair shows the same prompt run under the baseline version of your Claude-powered app and under the winning version, placed side by side. These pairs are a standard part of the final report for an eval hill-climb, the process of changing the app over several rounds and re-scoring it against a fixed eval.

Pick cases that illustrate the behavior your changes were targeting. She can then read both outputs and see the quality change directly, without having to take the number on faith.